Kwame is writing a TypeScript tool that starts a local Model Context Protocol (MCP) server for his astronomy club's observation logs and talks to it over standard input and output. He has installed `@modelcontextprotocol/client` but is guessing at where each class lives.

With the TypeScript MCP SDK 2.0.0 or higher, a client like his imports from two paths:

```typescript
import { Client, ProtocolError } from "@modelcontextprotocol/client";
import type { CallToolResult } from "@modelcontextprotocol/client";
import { StdioClientTransport } from "@modelcontextprotocol/client/stdio";
```

The main entry point, `"@modelcontextprotocol/client"`, provides `Client`, `ProtocolError` and the type `CallToolResult`, which is brought in with `import type`. `Client` is the object his program uses to talk to the server. `StdioClientTransport`, which takes the command that starts the server, comes from the subpath `"@modelcontextprotocol/client/stdio"`. These are the imports used in the TypeScript "Build an MCP client" tutorial.